A nonprofit's grants officer likes her daily message sweep in Claude Cowork, which groups unread Slack, Teams and Gmail messages by topic and drafts replies. The drafts don't quite sound like her, though, and she checks every one with equal care because she can't tell which are shaky. Two practices help. First, she drops an example she likes into the working folder, the notes folder she has given Claude access to in the Claude desktop app (such as Notes / Inbox-Sweeps), and Claude matches its structure and voice. Second, she adds one line to her prompt:

```
flag anything you're not confident about
```

The flags tell her where to look first when she reviews the draft.